**`@modelcontextprotocol/server-filesystem` started from Agent SDK code**

`@modelcontextprotocol/server-filesystem` is a local filesystem server for the Model Context Protocol (MCP). The Claude Agent SDK starts it from an `mcpServers` entry with `command` and `args`. The path in `args` has to exist for the server to start, and `/Users/me/projects` should be replaced with the session's working directory. This TypeScript example also permits the server's tools.

```typescript
import { query } from "@anthropic-ai/claude-agent-sdk";

for await (const message of query({
  prompt: "List files in my project",
  options: {
    mcpServers: {
      filesystem: {
        command: "npx",
        args: ["-y", "@modelcontextprotocol/server-filesystem", "/Users/me/projects"]
      }
    },
    allowedTools: ["mcp__filesystem__*"]
  }
})) {
  if (message.type === "result" && message.subtype === "success") {
    console.log(message.result);
  }
}
```